**Capacity planning note: what a warm prompt cache does for Claude API throughput**

Teams that run close to their input-token rate limit have a second reason to care about prompt caching, the feature that lets a request read a stored prefix instead of paying full input price for it. On the Claude API, cache reads are left out of input-token rate limits for most models. Haiku 3.5 is the documented exception, so a plan for that model should not assume the benefit. For the models it covers, an entry that survives an idle gap can raise effective throughput and lower the bill together.

Survival depends on reads. Whenever a request reads an entry, the entry's timer restarts, and that refresh carries no additional charge on either the 5-minute or the 1-hour TTL (time to live). Steady traffic, with requests on the same prefix starting less than 5 minutes apart, holds a 5-minute entry open indefinitely.

The read itself is billed, at a multiple of base input price that depends on the model:

| Model | Cache read price |
|---|---|
| Claude Fable 5.2, Claude Fable 5.1, Claude Mythos 5.2, Claude Mythos 5.1 | 0.025× |
| Claude Opus 5.6, Claude Opus 5.5, Claude Sonnet 5.6, Claude Sonnet 5.5 | 0.05× |
| Other models | 0.1× |

The models in the first row make it practical to trigger a read deliberately. A keep-alive on them is the previous request sent again with `max_tokens: 0`. Nothing is generated, so the budget line for it has no output tokens. It restarts the timer and is charged as one cheap cache read. The keep-alive must be unstreamed, and it is unavailable with structured outputs or inside Message Batches.